**Our repo is private, so can I just paste my Anthropic API key straight into the Claude Code GitHub Action workflow YAML?**

No. Never commit an API key or an OAuth token directly to your repository, and a workflow file is part of the repository. Store the credential as a GitHub Secret and have the workflow reference it:

```yaml
- uses: anthropics/claude-code-action@v1
  with:
    anthropic_api_key: ${{ secrets.ANTHROPIC_API_KEY }}
```

The same rule covers OAuth tokens. If you authenticate the Claude Code GitHub Action with a Claude subscription, save the token as a secret and replace that line with `claude_code_oauth_token: ${{ secrets.CLAUDE_CODE_OAUTH_TOKEN }}`.